**Are Claude API billing errors a kind of 403?**

*I've always lumped payment problems in with permission failures and checked for HTTP 403 in my Claude API client. Will that catch billing issues?*

It won't, because the two have separate status codes. In the Claude API, the error type `"billing_error"` is HTTP 402 and signals a billing or payment problem. The error type `"permission_error"` is HTTP 403 and means the action is not allowed for the credential you used. A check for 403 therefore covers `"permission_error"` and misses `"billing_error"`.

Add a branch for 402, or compare the error type string that the SDK exposes (`.type` in Python and TypeScript, for instance) with `"billing_error"`. Neither error is retryable.